# Questions and answers: agents, mcpdo and untrusted servers

**How does a coding agent learn to use `mcpdo`?**
`mcpdo` is the experimental MCP connection client in `@modelcontextprotocol/inspector`, and the package includes an agent skill for it. With the skill, the connections an agent holds become an extension of its toolset, and the agent knows to pass sign-in URLs along and to answer parked elicitations, which are server questions waiting on the daemon for a reply. Install it with `npx skills add modelcontextprotocol/inspector --skill mcpdo`.

**What does `mcpdo agent-help` print?**
Without a flag, it prints the guide. Adding `--skill-path` yields the path of the installable skill file. Adding `--instructions` yields a block to append to the project's `CLAUDE.md` or `AGENTS.md`.

**Does the daemon's token restrict the servers an agent connects?**
No. The token of the `mcpdod` daemon, which holds the connections, governs who may command that daemon. It has no bearing on what a server does once started, and a stdio server runs with the full privileges of the user.

**How can a doubtful stdio server be contained?**
Run it in a container by making the container the stdio command:

```bash
mcpdo connect @sandboxed -- docker run -i --rm --network none -v "$PWD:/work:ro" <server-image>
```

The network and mount flags should be adjusted to the server's needs. Including `@sandboxed` sets the connection's name, which would otherwise be `docker`.

**Do HTTP or SSE servers need the same treatment?**
They do not. Such servers run no code on the local machine, so process isolation does not apply to them.